**What is Major? I saw it among Claude's partner products.**

Major is a partner product with a listing on the Claude Marketplace at claude.com, where it appears under the heading "Enterprise App Building | Powered by Claude". The listing sums up the product in one line: "Build dashboards, automate workflows, and run agents on your company's data, governed by IT." That names three jobs. A company can put together dashboards, it can automate workflows, and it can run AI agents, all working on the company's own data, while the IT department governs how the platform is used.